An agent that needs a new tool and a different effort level partway through a long run pays for those edits in prompt cache re-writes, and the timing affects the amount. Anthropic ran five sessions per arm of a Claude Sonnet 5 triage agent (5-minute cache, list prices, August 24, 2026). Applying both edits in the middle of the session cost $0.20 USD more per session, with a 95% confidence interval from $0.11 USD to $0.29 USD, than holding them for the first request after the first compaction, the step that replaces earlier history with a summary.